**Taking a Claude animation into another product**

Seven outside tools could open an animation made by Claude as of October 8, 2026: Adobe, Descript, HeyGen, Higgsfield, invideo, Luma AI, and Runway. Anthropic said on that date that two more, Canva and Captions, were coming soon. These options are for users who want to develop an animation further after Claude has built it from their prompt in Claude Motion, which launched in beta that day.